**Showing an agent's reply as it is written**

A chat that displays text before the reply is finished has to merge partial text with the complete message. In the assistant-ui spreadsheet analyst quickstart for Claude Managed Agents, found in anthropics/claude-quickstarts, the merge rests on one property: the previewed text always matches the beginning of the final message word for word. Three kinds of event arrive in order: `event_start`, `event_delta` fragments, and the buffered `agent.message`. The reducer that turns events into messages adds each fragment to the text part and reconciles on the last event. The app asks for these previews by opening the stream with:

```
event_deltas: ["agent.message", "agent.thinking"]
```